**Handling refusals without an SDK or a model list**

Consider a service that talks to the Claude Messages API through raw HTTP, or one written in a language for which no SDK exists. Consider also a team that has no wish to keep updating its fallback model names, a team that has tested a specific replacement model and wants it used, and a team that needs one request to end in an answer despite a refusal from the first model. Each of these needs points to server-side fallback, a beta feature in which the API performs the retry.